One internal form creates the Anthropic-side record for every new client of a landscape-design assistant that runs Claude on Amazon Bedrock. The form marks the attestation step as mandatory, and an operator is stuck on a garden center that chose the standard plan.

That record is a user profile, which identifies an end customer (a company the platform serves Claude to) to Anthropic. The standard plan doesn't include Enterprise Frontier Safeguards (EFS), the feature that keeps retained prompts and responses in storage the customer controls. When an end customer won't use EFS, the platform creates the user profile without the attestation.

The form needs a branch. For clients without EFS, it skips the attestation and also skips the Bedrock project, which these clients don't need. Their requests carry only the user profile ID, and Amazon stores and reviews any of those requests that are retained.